**Enterprise Admin Console sign-in and the computer's managed settings**

Sign-in to an Enterprise Admin Console organization behaved differently as of Claude Code 2.1.337, released December 4, 2026. It kept the computer's managed allow rules and its default mode. It also kept the computer's status line and MCP server list, with one exception: those two were kept unless the console had its own status line or MCP server list.